To send an agent from a skill's instructions to another file in the same skill, an author writes the path starting at the skill's top-level folder. A guide is linked like this:

```markdown
See [the reference guide](references/REFERENCE.md) for details.
```

A script to execute is written as `scripts/extract.py`. Both forms follow the Agent Skills convention for file references in `SKILL.md`: relative paths from the skill root.